A command-line tool that echoes an agent's replies to the console needs the text out of each Claude Managed Agents message event. With the Anthropic Java SDK (beta API), it skips events of other kinds, walks the message's content blocks, and prints a block only when the block holds text. The filter is `isAgentMessage()` and the path to the blocks is `asAgentMessage().content()`.

```java
for (var event : stream) { // Java SDK 3.3.0+
    if (event.isAgentMessage()) {
        event.asAgentMessage().content().forEach(block -> block.text().ifPresent(textBlock -> System.out.print(textBlock.text())));
    }
}
```

Here `stream` is the result of `client.beta().sessions().events().streamStreaming(session.id())`.